# Comparing the three video helpers on Zoom's IMeetingVideoController

The Zoom plugin in anthropics/knowledge-work-plugins describes three sub-helpers that a Zoom Meeting SDK app reaches through `IMeetingVideoController`. They differ in what they act on and in what must be true before they can be used.

| Helper | Getter | Platform | Acts on |
|---|---|---|---|
| `IMeetingCameraHelper` | `GetMeetingCameraHelper(userid)` | Cross-platform | A remote participant's pan-tilt-zoom camera |
| `ISetVideoOrderHelper` | `GetSetVideoOrderHelper()` | Windows-only | The order of videos in gallery view |
| `ICameraController` | `GetMyCameraController()` | Windows-only | The local user's camera device |

**The remote camera helper depends on permission.** A null result from `GetMeetingCameraHelper(targetUserId)` indicates that the user was not found or has no controllable camera. With a valid helper, the plugin's example goes ahead at once if `CanControlCamera()` returns true. If it returns false, the code calls `RequestControlRemoteCamera()` and waits for the result callback.

**The order helper depends on role and sequence.** Only a host or co-host may arrange videos for everyone, and users cannot be added until `SetVideoOrderTransactionBegin()` has been called. It handles no more than 49 users, and a position given to more than one user goes to whichever was assigned last.

**The local camera helper depends on the SDK version.** It offers device-level control of the user's own camera and is fetched inside a Windows guard:

```cpp
#if defined(WIN32)
ICameraController* cameraCtrl = videoCtrl->GetMyCameraController();
if (!cameraCtrl) return;
#endif
```

The plugin's guide lists no methods for `ICameraController`. It warns that the interface details depend on the SDK version and directs developers to check the headers.